**One of the tools my team relies on has no Claude connector. I assume that means Claude can't touch it?**

That assumption is wrong if the tool runs in a browser. Claude in Chrome, which lets Claude read, click and navigate websites in Chrome, is the bridge for tools that don't have a connector. For anything that lives in a browser, Claude can read the pages and also act on them, so a missing connector doesn't shut it out. If the tool requires authentication, sign in yourself first, since Claude can't log in on your behalf and works in the session you have already opened. Keep in mind that Claude sees what you see there, including anything you have access to.